**Q: Unattended scheduled agent in launch-your-agent: is there an archetype?**

There is, under the name "Recurring compliance / digest scan." The examples bank of Anthropic's launch-your-agent skill describes it as a scheduled sweep that runs and files its report without anyone present. The three examples are a weekly compliance scan, a nightly data sync and a daily digest.

It is drawn from the Claude Managed Agents scheduled-deployments docs and the launch blog. The docs page uses the weekly compliance scan as its running example, with the schedule `0 20 * * 5` in America/New_York, while the launch post names the nightly sync and daily digest. As next directions, the bank lists a limited-networking allowlist, webhook notifications, and outcome grading per run.